A BAA (Business Associate Agreement) with Anthropic, held together with Legacy Zero Data Retention (ZDR), sends a company's Enterprise Frontier Safeguards (EFS) setup on Claude Platform to a new organization. The rule applies when the company has both. Such a company must not confirm that its current organization is free of protected health information (PHI). The prohibition covers a confirmation in the Verification Portal as well as one given through the account team.